Unknown tools should wait for a person, and tools you have named can be judged by the server. That principle shapes MCP toolset setup in Claude Managed Agents (beta). A tool that shows up on the MCP server later has no policy entry of its own, so it falls to the toolset's `default_config`, where `always_ask` holds it for approval. Tools you list in `configs` each receive `auto`, whether they read or change data, unless a data-changing tool has irreversible effects outside the sandbox. That tool should be `always_ask`.